**Pairing session: why the same `speed` setting works on one platform and fails on another**

Ines and Tobias maintain a summarizer that uses fast mode, Claude's premium option for faster output generation. Tobias opens the Python SDK call that works against the Claude API:

```python
client = anthropic.Anthropic()

response = client.messages.create(
    model="claude-opus-5-5",
    max_tokens=4096,
    speed="fast",
    messages=[{"role": "user", "content": "Summarize these meeting notes"}],
)

for block in response.content:
    if block.type == "text":
        print(block.text)
```

**Tobias:** One extra argument on the ordinary Messages call, and I print the text blocks. The same request to our `claude-opus-5-5` deployment on Microsoft Foundry returns an error. Claude Opus 5.5 supports fast mode, so why?

**Ines:** On Foundry the deployment decides the speed. If you send a `speed` value that the deployment doesn't support, you get an error, even when the model itself supports that speed. A `claude-opus-5-5` deployment rejects `"fast"`.

**Tobias:** What do I send instead?

**Ines:** Target a deployment of `claude-opus-5-5-fast` and drop `speed` from the request. Foundry gives fast mode its own model IDs.

**Tobias:** And if we change models later?

**Ines:** Claude Fable 5.2 uses `claude-fable-5-2-fast`, and Claude Mythos 5.2 uses `claude-mythos-5-2-fast`. The rule stays the same: deploy the `-fast` model and leave `speed` out.

**Tobias:** We're also prototyping this in Managed Agents.

**Ines:** That's a third place for the setting. You put `speed: "fast"` on the agent's model object. So it's on the request for the Messages API, on the model object for Managed Agents, and in the choice of deployment for Foundry.